**Q: scArches with scANVI: what calls, in what order, before training?**

There are four. The label transfer reference of the scvi-tools skill, in the bio-research plugin of Anthropic's knowledge-work-plugins repository, loads the saved reference model, freezes its layers, prepares the query AnnData object, and builds a query model from the reference. It calls the `freeze_layers()` step "surgery", meaning the step that prepares the reference for query integration.

```python
scanvi_ref = scvi.model.SCANVI.load("reference_model/")

# Surgery: prepare for query integration
scanvi_ref.freeze_layers()

scvi.model.SCANVI.prepare_query_anndata(adata_query, scanvi_ref)
scanvi_query = scvi.model.SCANVI.load_query_data(adata_query, scanvi_ref)
```

Here `adata_query` is the new, unannotated dataset, and `scanvi_query` is the model that gets trained next.